For the MCP connector, server names deserve a review before a move to Claude Sonnet 5.6. A short name built from ASCII letters, digits, hyphens, and underscores, such as `orders_db-2`, needs no change. Any other name should be tested against the Claude API, and the server renamed if the API rejects it. Some names that Claude Sonnet 5.5 accepts return a 400 error on Claude Sonnet 5.6; `localhost:8080` is one, because of its colon.